**Q: In an MCP resource read result, `contents` is just one object holding the file's text, right?**

No, it is an array. In the Model Context Protocol 2026-07-28 schema, `ReadResourceResult` (the result a server returns for a `resources/read` request) declares the field like this:

```ts
contents: (TextResourceContents | BlobResourceContents)[];
```

Each item in that array is one of two types, `TextResourceContents` or `BlobResourceContents`. A client that parses `contents` should therefore iterate over it and be ready for either type in any position, instead of assuming a single text object. A server returning one text file still wraps it in an array with a single `TextResourceContents` item. The field is required.